**Q: One figure in my Claude Motion animation is wrong. If I fix it, will the whole thing come back looking different?**

It won't. Each animation from Claude Motion (beta, Team and Enterprise plans) is code that animates its text, charts, shapes, and images, so a single detail can be changed by itself. You can swap a word, correct a number, or adjust the timing, and everything else remains as it was. In your case, a chat request such as "Change the Q3 number to 18%" updates that figure and leaves the other scenes and content untouched. There is no need to start over for a small correction.